Standing consent is a clause in the description of `Workflow`, the custom fan-out tool in Anthropic's Python orchestration mode example (Claude API, `claude-opus-5-6`). Normally the tool is opt-in. While a mid-conversation system message confirms the session-level mode is on, the clause makes running parallel agents the default and favors adversarial verification, in which a second wave of agents checks the first wave's findings.

```python
"Standing consent: while a system message confirms orchestration mode is on, that "
"opt-in is standing. Author and run a workflow for every substantive task by default, "
"and lean toward verifying findings adversarially. Work solo only on conversational "
"turns or trivial mechanical edits. When a system message says the mode is off, "
"revert to the opt-in rule above."
```